A product manager at a poetry-workshop app files one ticket: "When Claude says no, try again and don't waste anything." The engineer who picks it up finds the request too vague to estimate and wants to break it into parts that match what Claude Platform offers.

Three linked concepts cover the ticket. A refusal is the response to a refused request, with its own fields and a category. Fallback lets another model take over that request, either server-side through the `fallbacks` request field or client-side through SDK middleware. Fallback credit is redeemed by a retry that uses the refusal's credit token, subject to conditions on when a refusal has a token and what the retry must match.

The engineer files three tickets in that order: recognize the refusal, choose a way of falling back and a model that can take over, and redeem the credit when a token is present.